**Q: Our infra lead wants a one-paragraph brief before approving a self-hosted sandbox for Claude Managed Agents. What does it take, and what do we become responsible for?**

The switch itself is a small piece of configuration:

```
config: {type: self_hosted}
```

Around it, the setup uses `ANTHROPIC_ENVIRONMENT_KEY`, `EnvironmentWorker.run` / `handle_item`, `environments.work.poller(drain)` and `beta_agent_toolset`. The part that your lead should weigh most is ownership. With a self-hosted sandbox, the customer owns four security areas: hardening, egress, key custody and trust boundaries. Those duties land on your team, so the brief should name who handles each of the four before the sandbox goes into use.